**Q: New here, sorry if this is obvious. Part of my workflow is a desktop program with buttons, menus and forms. Can Claude operate something like that, or only text and commands?**

Claude can operate it through the computer use tool, one of the Anthropic-provided tools on the Claude API. It is meant for tasks that involve a GUI (graphical user interface), a web app or another visual interface. Claude takes screenshots to see what is on the screen, then issues mouse and keyboard commands to act on it, for instance clicking a menu item or typing into a form field.

Computer use can be self-hosted, where you run the environment, or Anthropic-hosted.